**`toFile` signature and whether it needs `await`**

*I've seen `toFile` called with `undefined` in the middle, and always with `await`. What does it accept? Anthropic TypeScript SDK on Node.*

`toFile` is the helper in `@anthropic-ai/sdk` that converts a read stream, a `Buffer` or a `Uint8Array` into something an upload parameter accepts. You await it, then pass the result as `file`. The data comes first and an options object with the content `type` comes third. The middle argument is a name such as `"file"`, or `undefined`, as in the stream call below:

```typescript
import fs from "node:fs";
import Anthropic, { toFile } from "@anthropic-ai/sdk";

const client = new Anthropic();

await client.files.upload({
  file: await toFile(fs.createReadStream("/path/to/file"), undefined, {
    type: "application/json"
  })
});

await client.files.upload({
  file: await toFile(new Uint8Array([0, 1, 2]), "file", { type: "text/plain" })
});
```

A buffer works the same way: `await toFile(Buffer.from("my bytes"), "file", { type: "text/plain" })`.